`activity_types%5B%5D=anthropic_access` is an optional query string filter for the Compliance API Activity Feed on Claude Platform on AWS. It limits the response to Access Transparency events, the records of someone at Anthropic viewing your data. Keep the brackets encoded as `%5B%5D`, or the signature on the AWS-signed request won't match.

```http
GET /v1/compliance/activities?activity_types%5B%5D=anthropic_access
```